**I'm about to generate the key for our self-hosted Agent Proxy, which we're running in Kubernetes. Anything I should sort out before I do that?**

Settle where the key is going first. For a self-hosted Agent Proxy that runs in a Kubernetes pod, confirm three things about the key's destination before you issue it: the cluster context, the namespace, and the name of the Secret that will hold it. In the example manifest, the namespace is `agent-proxy` and the Secret is named `agent-proxy-key`. Also check that `kubectl` can actually reach that namespace. Only when those checks are done should you issue the key and place it in the Secret.